Pulling selected fields out of a Claude API response in the shell needs no `jq` when you use the Anthropic CLI (`ant`). You write a GJSON path, such as `id` or `'{id,name,model}'`, and hand it to the global `--transform` flag. Write the path with its target in mind: for a list endpoint, `ant` evaluates it item by item rather than on the envelope. When the entire page is what you want to address, add `--format raw`.